Finding a property to buy or rent from inside a Claude conversation is the purpose of one of the plugin listings in the Claude marketplace. It works by linking Claude to a property service, so that the user's requests reach that service's listings. The service is idealista, and its marketplace page is claude.com/marketplace/plugins/idealista, where users are invited to connect idealista with their Claude.